**Q: My Zapier lookup came back empty with no error, so there's simply nothing to find. Safe to assume?**

That assumption is unsafe. According to the Zapier reference in the build-connector skill of Anthropic's Small Business plugin, a disconnected app account, a deprecated action version and a reached task limit all share one failure signature: nothing errors, and the action just produces nothing. Its rule is "Empty output from a Zapier action is broken until proven empty." Before reporting "no records," the reference tells Claude to check `inspect_zapier_actions`, the tool that shows currently enabled apps and actions. For a Zap, a standing automation on Zapier's side, the check is its run history.